A nightly job that Noor set up runs Claude Code unattended to publish release builds. One morning the build is missing, and the log says:

```text
MCP server "<name>" tool "<tool>" timed out after <N>s. The server asked the user a question, and no answer came before the time limit.
```

The job runs in Claude Code's non-interactive mode. During a tool call, the MCP server that supplies her publishing tool asked for input through elicitation, which is how a server puts a question to the user. The call's time limit ran out before an answer came. The rest of the message tells Claude not to call the tool again in that turn, to report the unanswered question, and to wait for the user's reply.

Before v2.1.310, the result ended at `timed out after <N>s` and said nothing about the question.